`~~monitoring` is the placeholder for the Monitoring category of connectors in the Engineering plugin of anthropics/knowledge-work-plugins. Wherever it appears in plugin files, it stands for the monitoring tool that the user has connected. The plugin includes a Datadog MCP server for this category. New Relic, Grafana and Splunk are the three products that the plugin's CONNECTORS.md lists as other options.